**Telling Claude about a background hook failure in Claude Code**

A slow check in a Claude Code command hook can run in the background and still report a failure to Claude. The script exits with code 2 and writes its message to stderr; stdout is used when stderr is empty. Claude is woken and receives that text as a system reminder. The field that enables this is `asyncRewake`. If the goal is simply to avoid blocking, `async: true` covers it. Neither setting has any effect on `Interrupt` hooks.

```json
{
  "type": "command",
  "command": "/path/to/lint-check.sh",
  "asyncRewake": true
}
```